Once starting a subagent no longer blocks, a Claude Fable 5.1 lead agent in a coding agent has lost the pause it used to get automatically. It may still reach a point where it wants a delegated result before continuing. Cover that case by adding another tool, distinct from the one that launches subagents, whose purpose is to let the lead wait for a result: a wait tool.